**One note in our store has drifted a long way from what we first wrote. How do I see the edits to just that note?**

Filter the version list by the note's ID. Claude Managed Agents (beta) records each change to a memory as a memory version, an immutable snapshot, and ListMemoryVersions accepts a `memory_id` filter:

```http
GET /v1/memory_stores/{memory_store_id}/memory_versions?memory_id={memory_id}
anthropic-version: 2026-10-21
anthropic-beta: agent-memory-2026-07-22
x-api-key: <key>
```

Pass the memory's `mem_...` ID as the value. Results are ordered newest-first, so the top entry is the latest change and you read downward to go back in time. To see the full text at any point, fetch that version by its `memver_...` ID with GetMemoryVersion.